Requests to automate one chore after another are piling up on a department head's desk, and he is unsure whether he may turn any down. Brandon Fuller, CTO of the legal document delivery company ABC Legal, would say yes. Among his working principles for deploying Claude Managed Agents, listed in Anthropic's August 17, 2026 customer story, is that not every task deserves an agent.

His reason is that the cost is real, so every team has to think in terms of value over cost. In Fuller's view the work has two parts. One is picking tractable problems that genuinely save time or create automation. The other is being willing to say that a given task is not worth an agent. Applied to the pile of requests, that means weighing each chore's value against the cost of running an agent for it.